# A note to a new teammate about our tool streaming setup

Welcome aboard. You asked why our Claude API document editor treats its `write_document` tool differently from its other tools.

The tool takes an entire document as one parameter, and the editor is sensitive to latency. We therefore gave it fine-grained tool streaming, which gets the first fragment of a large parameter, such as a document or a code block, to the client sooner than standard buffered streaming does. The price is that the API doesn't validate the JSON, so our client has to cope with input that is partial or invalid.

You won't find a separate event parser for this. The fragments come in the same Streaming messages events that ordinary tool use produces. Our handler joins them into the full input, wraps the JSON parse in error handling, and returns unparseable input to Claude.

We switch the feature on with `eager_input_streaming: true` in the tool definition, on a streaming request. Older code may send the `fine-grained-tool-streaming-2025-05-14` beta header, which that field replaces. With the header present, any tool that leaves the field unset becomes fine-grained, and only an explicit `false` holds a tool to buffered streaming.

Please don't reintroduce the header. A request that carries it alongside a computer use or browser use toolset entry is rejected by the API. If you add either toolset, leave the header off and put `eager_input_streaming` on whichever user-defined tools need unbuffered input.